Moving from hand-written URLs to the SDK or the `ant` CLI changes how a project report is expressed but not where its tag filter travels: keys and values still land in the URL and can be recorded in request logs. For the Usage and Cost Analytics API beta (`analytics-usage-cost-2026-08-24`), a tag filter such as `{"claude_project": {"team": ["search"]}}` goes in `tags` (CLI `--tags`). Project IDs go in `claude_project_ids` (CLI `--claude-project-id`). A grouping value like `tags.claude_project[team]`, the part after `group_by[]=`, goes in `group_by` (CLI `--group-by`).